**I reverted to the previous `axt-verify` build after a day on the new one, and now some events fail. Why?**

Most likely the earlier build read a `--state` file that the newer release had already saved. In that situation, the earlier release of `axt-verify`, Anthropic's verifier for the Access Transparency transparency log (beta), reports each event that was waiting for a checkpoint as a verification failure.

The precaution has to be taken before the newer release runs for the first time. Copy the state file:

```bash
cp /var/lib/axt-verify/25f6429a-3293-49bf-afed-cb312911554b.state \
   /var/lib/axt-verify/pre-upgrade.state
```

If you later go back to the earlier release, pass it that copy through `--state`, never the file that the newer release wrote.